Finding, describing and reading input tables are named in three tools of a Claude marketplace plugin: `abacum_find_input_tables`, `abacum_describe_input_table` and `abacum_read_input_table_rows`. Edits are named in four others. Two of those carry the word preview, `abacum_preview_input_table_edits` and `abacum_preview_version_edits`, and the remaining pair are `abacum_apply_input_table_edits` and `abacum_edit_input_table_values`. All seven belong to the Abacum plugin for Claude.